**Questions about versions in a manual Claude plugin marketplace**

A manual marketplace is an organization plugin marketplace, available on Team and Enterprise plans, whose plugins are uploaded as ZIP files in Organization settings > Plugins & skills.

*I uploaded a ZIP without the bad file. Is the file gone?*
No. An upload with the same plugin name is saved as a new version, and all earlier versions are kept. Members who can see the plugin can still open them.

*Would reverting help?*
Reverting changes which version members get and deletes nothing. Removing a file means deleting the whole plugin and adding it again.

*The file contained an API key. What comes first?*
Change the key before any cleanup. The same goes for a password, since people may already have a copy.

*What is the replacement sequence?*
Delete the plugin from the "Inventory" tab, upload the fixed plugin, and then set its access again.

*What happens if I skip the access step?*
The re-uploaded plugin uses the marketplace's default access until you set its own.

*When do members get the replacement?*
Changes arrive on each member's next session or plugin refresh. In Claude Code, they arrive the next time the user starts Claude Code.

*Members say the plugin has vanished. Where do I look?*
Check its installation preference first, because "Not available" keeps it out of members' view. Then confirm that both Cowork and Skills are enabled for the organization, as plugin marketplaces require the two.